**Q: I want to decide centrally which tools and commands Claude Code can use, and stop developers from skipping permission checks with that "dangerously" flag. Which settings do that?**

Use Claude Code managed settings, the organization policy that takes precedence over local developer configuration. Permission rules for specific tools and commands go in `permissions.allow` and `permissions.deny`.

Those arrays merge entries from lower-precedence settings, so developers can extend your lists but can't remove entries from them. Two permission lockdown keys tighten things further:

- `allowManagedPermissionRulesOnly` limits which permission rules from developers' own settings apply.
- `permissions.disableBypassPermissionsMode` disables the `--dangerously-skip-permissions` flag.

Deliver the settings from the Claude admin console, your mobile device management (MDM) system, or a file on disk.